**Q: I need the `-p tests._alias_httpx` flag for `anthropic` Python SDK 1.x, but we already set `addopts`, and some repos keep pytest settings in `pytest.ini` or `tox.ini`. Overwrite? Move everything to `pyproject.toml`?**

Neither is needed. Merge the flag into your existing `addopts` value so that your current options survive. The `pytest.ini`, `setup.cfg` and `tox.ini` equivalents work the same way as `pyproject.toml`, so each repository can keep its configuration file.

The flag loads this file as an early plugin:

```python
# tests/_alias_httpx.py
import httpx2

httpx2.alias_httpx()
```

That call makes `import httpx` resolve to `httpx2`, the HTTP library under SDK 1.x, before `respx`, `pytest-httpx` and the test modules load. Alongside the flag, set `pythonpath` to the project root, written `pythonpath = ["."]` in `pyproject.toml`.